**The six project tag endpoints**

List Project Tag Keys, along with five other endpoints, makes up the beta project tag surface of the Claude Admin API. Paths are relative to `https://api.anthropic.com/v1/organizations/apps`:

```text
List Project Tag Keys     GET  /project_tag_keys
Get Project Tag Key       GET  /project_tag_keys/{project_tag_key_id}
List Project Tag Values   GET  /project_tag_keys/{project_tag_key_id}/values
Add Project Tag Value     POST /project_tag_keys/{project_tag_key_id}/values
Get Project Tags          GET  /projects/{claude_project_id}/tags
Update Project Tags       POST /projects/{claude_project_id}/tags
```

Four of them read with `GET`, and two write with `POST`.